A crowded room or a busy street puts several voices within reach of the microphone, which makes it harder for Claude to pick out the person speaking to it. For a spoken conversation with Claude in such a place, hold-to-speak control is more reliable: that option is push-to-talk mode. The continuously listening default, hands-free mode, suits a quiet room, because it works best when Claude hears a single voice. Both belong to voice mode in the Claude apps.